A consultant's days are filled with back-to-back meetings, and she rarely pauses long enough to open an assistant and type a request. She wonders whether there is a version of Claude that makes the first move at work.

Claude Duet is the product built around that idea. Anthropic describes it as an app for busy professionals where Claude comes to you first as a proactive agent, and presents it under the title "Meet Claude Duet: Your Proactive Agent for Work." Claude Duet is out of research preview and available in more than 150 countries for Pro, Max, Ultra, and Team plans, with no waitlist. Anthropic says it is working to bring the app to the EEA, the UK, and Switzerland next. The consultant needs one of those four plans and a country where Claude Duet is offered.